When all of a Python client's Claude API calls go to the same workspace, the workspace ID can be set once at construction:

```python
workspace_client = Anthropic(
    default_headers={"anthropic-workspace-id": "wrkspc_01AbCdEfGhJkLmNpQrStUvWx"},
)
```

When the workspace is chosen for an individual request, the header goes on the call itself:

```python
client = Anthropic()
message = client.messages.create(
    model="claude-opus-5-6",
    max_tokens=1024,
    messages=[{"role": "user", "content": "Hello, Claude"}],
    extra_headers={"anthropic-workspace-id": "wrkspc_01AbCdEfGhJkLmNpQrStUvWx"},
)
```

Keys scoped to the organization need the header on each Claude API request. The SDK's client-wide argument is `default_headers`, and the per-request one is `extra_headers`.